By default, a scheduled task in Claude Desktop on 3P (third-party) reuses a persistent MCP tool approval with no time limit, apart from folder deletes at 30 days. Since version 2.7032.0, an administrator can cap that reuse with a whole number of days from 0 to 3,650, where `0` switches it off. The cap does not override Claude Code allow rules: in Code, a rule in user or project settings continues to allow the tool until someone removes it, `0` included, and earlier approvals usually took that form. The key is `mcpScheduledTaskApprovalLifetimeDays`, labeled "Scheduled-task tool approval lifetime".